**Can an installed plugin loosen a verdict at the judging step?**

Almost never, where Claude Code's security default for organizations is seated. A plugin that a person installed can make a tool verdict stricter, and it can allow a call that it originated itself, but it cannot allow calls made by anyone else. The event where this tighten-only rule applies, with its single own-call exception, is `tool.judge`, and the built-in mod that enforces it over the `user` tier is sec-default.